With a demo running on his own computer and many other tabs open, a freelance developer wonders whether some unrelated website could quietly use his app and his account. The road trip planner quickstart in anthropics/claude-quickstarts treats that risk as real. A web page open in the same browser can POST to `localhost:3000` with no preflight, and a DNS rebinding page can make itself same-origin with it. Either one could create Managed Agents sessions on his Anthropic credentials.

The guard is `src/proxy.ts`, which refuses an `/api/*` request in three cases: its `Host` is not loopback or listed in `ALLOWED_HOSTS`, its `Origin` does not match `Host`, or the browser marks it `Sec-Fetch-Site: cross-site`. If he later serves the app from a public hostname, he should set `ALLOWED_HOSTS` to that hostname, and real authentication still has to go in front of the routes first.